**A missing key in output that passed validation**

Tomás's Python report lists TODO comments gathered by an agent. It prints a few rows and then crashes with a `KeyError` on `author`, even though the data matched his schema.

This follows from how structured outputs work in the Claude Agent SDK. Fields left out of a schema's `required` array are optional, and the agent omits those it cannot fill. Tomás requires only `text`, `file` and `line`, and git blame information might not be available for all files, so some items have no `author`. His code has to test for the field first. Here `message` is the result message from `query()`:

```python
data = message.structured_output
for todo in data["todos"]:
    print(f"{todo['file']}:{todo['line']} - {todo['text']}")
    if "author" in todo:
        print(f"  Added by {todo['author']} on {todo['date']}")
```

In TypeScript the matching guard is `if (todo.author)`.